Support for the mid-conversation `role: "system"` message, an operator instruction added to `messages[]` in the Claude API, should be worked out before the request is built. The two inputs are the model ID and the platform. Sending the message and catching an error is not the way to decide. When the combination lacks the feature, place the instruction in a `<system-reminder>` block within a user turn. That fallback is weaker against prompt injection, because anything that writes to user-visible input can forge it, which is not true of `role: "system"`.